"The pod already has a service account, so why does Anthropic want another one?" asks a developer building a crossword-clue generator. They are two different identities, and in Claude API Workload Identity Federation (WIF) a federation rule connects them. The Kubernetes one appears in the pod's token as `system:serviceaccount:<namespace>:<service-account>`. The Anthropic one has an ID beginning with `svac_`. The rule matches the first and names the second as its target:

```json
"match": {
  "subject_prefix": "system:serviceaccount:inference:inference-worker",
  "audience": "https://api.anthropic.com"
},
"target": {
  "type": "service_account",
  "service_account_id": "svac_..."
}
```

In the pod's environment, `ANTHROPIC_SERVICE_ACCOUNT_ID` takes an `svac_...` ID rather than the Kubernetes name, and `ANTHROPIC_FEDERATION_RULE_ID` takes the `fdrl_...` ID of the rule that does the mapping.